An engineer reviewing a workload's Claude API authentication setup may find several Anthropic IDs and need to know which is which. The first characters answer that. The rule that maps matching JWTs to an identity has an ID starting with `fdrl_`. The registered OIDC provider whose signatures Anthropic trusts has one starting with `fdis_`. The non-human identity that the workload acts as has one starting with `svac_`. In order, these are the federation rule, the federation issuer, and the service account of Workload Identity Federation.